**Choosing an API for a research assistant that quotes its sources**

*I'm designing a research helper and leaning toward Claude Managed Agents. Each claim needs the supporting passage attached by the API. Will that plan work?*

That requirement points you to the Messages API, because the citations feature is not available in Claude Managed Agents. Citations are what attach supporting passages to Claude's claims: you send a `document` content block with citations enabled, and text blocks in the response can carry a `citations` list with fields such as `cited_text` and `document_index`. The feature is offered through the Messages API at `/v1/messages`, where it is available for all models. Build the part of your helper that needs API-generated citations on Messages requests.